**`thinking.display` for narration between tool calls**

`thinking.display` controls what an application receives in `thinking` blocks from Claude Fable 5.2. On this model, the text written between tool calls arrives as progress-update `thinking` blocks, at most one before each tool call. The value `"updates"`, which is in beta, returns those progress updates as text while reasoning stays hidden. The value `"summarized"` returns both. An interface that shows the narration sets one of the two and then renders the non-empty `thinking` blocks found between `tool_use` blocks.